**A teammate and I both hit a cloud credential error in Claude Code, but our messages give different advice. Are these two separate problems?**

Compare the opening words. In the Claude Code errors `AWS credentials expired or invalid`, `AWS authentication failed` and `Google Cloud credentials expired or invalid`, the action hint in the middle changes with each person's setup. One of you might be told to run a command such as `aws sso login --profile myprofile`, while the other reads that credentials are managed by this environment.

Only the leading phrase is stable, so identify the error by that part. Matching leading phrases mean you have the same error, and each of you should act on the hint in your own message.